A financial planner sits down with a retired couple once a year to go over their accounts. The numbers are spread across several records, and she wants something short that she can glance at during the conversation. In the Meeting Prep Agent plugin, listed in the Claude marketplace on claude.com, the component for this is client-review.

client-review prepares for client review meetings by pulling account data together into a concise, meeting-ready format. The result has four parts: a portfolio performance summary, allocation analysis, talking points and action items. For the planner, the first two show how the couple's portfolio performed and how it is divided, while the talking points and action items cover what to say and what needs doing.